SEP-2243 (created 2026-02-04), which mirrors MCP request fields into HTTP headers on the Streamable HTTP transport, intentionally defines no limit on individual header value length, total MCP header size or the number of custom headers. Headers are solely an HTTP concept, and HTTP itself (RFC 9110) specifies no header size limits. The appropriate limit depends on the deployment environment, which only the service operator can determine. Common HTTP infrastructure still imposes limits of its own. The SEP is a Final historical record, and the current specification is authoritative.